To keep credentials out of the environments of the Bash commands, hooks, and stdio MCP servers that Claude Code launches, turn on the subprocess environment scrub. It identifies credentials from either the variable's name or the variable's value. Don't count on it to remove GitHub tokens or proxy settings, since both stay. Users of `claude-code-action` who configure `allowed_non_write_users` get the scrub automatically. To enable it yourself, set `CLAUDE_CODE_SUBPROCESS_ENV_SCRUB` to `1`.

```powershell
$env:CLAUDE_CODE_SUBPROCESS_ENV_SCRUB = "1"
claude
```